**Replacing a menu of canned replies**

"Press 3 for refunds" is roughly how the help bot in a concert-ticketing app works. Fans who explain that they moved seats, then ask a follow-up about the price difference, get an answer that ignores everything they typed before. The developer wants a conversation that takes the customer's situation into account.

The matching resource on Claude Platform is the customer support agent use-case guide. It shows how to build chatbots with Claude that are intelligent and context-aware, with the aim of improving customer support interactions. Context awareness is the quality that the menu-driven bot lacks.

The guide is at https://platform.claude.com/docs/en/about-claude/use-case-guides/customer-support-chat. It is separate from the ticket routing guide, which is about classifying and routing tickets. This team needs something that converses with fans, so the support agent guide is the one to open.